The deprecation criteria of the Model Context Protocol (MCP) give four grounds for proposing that a specification feature be deprecated:

- Another feature covering the same use cases has superseded it.
- It presents a security, privacy, or interoperability risk that cannot be mitigated in place.
- Ecosystem telemetry or SDK maintainer consensus indicates negligible adoption relative to its maintenance cost.
- The Core Maintainers deem deprecation appropriate for any other reason.